**Bearer token for the MCP Tunnels API**

The `Authorization` header on a call to the MCP Tunnels API (Claude Platform, research preview) carries an access token obtained through Workload Identity Federation (WIF). That token must hold the scope `workspace:manage_tunnels`, and it is sent in bearer form:

```
Authorization: Bearer <token>
```

Every MCP tunnels endpoint has this requirement, whether the call creates a tunnel, registers a CA certificate or rotates the tunnel token. Admin API keys are not accepted on any of them. Claude Enterprise tunnels use their own tunnel credentials instead.